# Questions reviewers ask about the Binder Gauntlet reference ranges

Binder Gauntlet's back-tests page gives computed developability ranges for 24 public proteins, as a yardstick for de novo miniprotein designs.

**Do all 24 references have structures?**
No. Eighteen have a structure and 15 have a partner chain. Antibody Fab chains were cut down to the Fv, the variable regions.

**Can reference and design structure values be compared directly?**
They are not like for like. Experimental structures miss disordered loops and termini, a median 6% of each sequence, so references read slightly more hydrophobic than complete models. Designs are measured on a predicted complex, and mixed tables should label each kind.

**Why are full antibody chains absent?**
They are not size-matched. The full heavy and light chains of atezolizumab and durvalumab, the 340-residue taldefgrobep alfa chain (half antibody constant region) and obligate-oligomer subunits such as designed nanoparticle components, whose free surface is an assembly interface, are in no range, though they may serve as context.

**Are troubled drugs represented?**
Some are. By public record, which was not re-verified, aprotinin was suspended for some years after a safety trial, desirudin was later commercially discontinued, ecallantide's label carries an anaphylaxis warning, and brolucizumab has a post-marketing immunogenicity and retinal-vasculitis signal. Failures rarely publish sequences, and the failures and safety cases included failed for reasons no sequence descriptor measures.

**Is the instability index useful?**
The page shows it "because it is asked for, not because it discriminates". It sits with lysine count, helix-favouring residue share and absorbance at 280 nm of a 1 mg/ml solution, where zero means not measurable.